A purification specialist worries that some designed proteins are too greasy and asks how that is quantified. The Binder Gauntlet back-tests (anthropics/life-sciences, `binder-gauntlet/backtests.md`) describe hydrophobicity in two groups.

The sequence group has GRAVY (mean Kyte–Doolittle hydropathy), the longest run of A/F/I/L/M/V/W/Y, the highest mean hydropathy over any 7-residue window, the number of 7-residue windows with mean ≥ 1.5, and the aromatic fraction (F, W, Y).

The surface group has the share of the unbound surface carried by F/I/L/M/V/W/Y residues, the largest hydrophobic surface region both unbound and with interface residues removed, and the hydrophobic share of the surface left exposed in the complex. The residue lists differ: alanine counts in the sequence run but is deliberately excluded from the unbound surface share. These are computed descriptors and are not stability measurements.